**Q: When Claude Code hands work to a sub-agent, can I say how much effort that sub-agent should use? Some of the delegated jobs are trivial and some are hard.**

You can. Claude Code 2.1.292, released October 6, 2026, added an `effort` parameter to the Agent tool, the tool through which Claude runs sub-agents. The parameter was added so that Claude runs a sub-agent at the effort level you ask for. In practice, you name the effort level you want when you ask Claude to delegate the job, and the Agent tool's `effort` parameter carries it. That lets you ask for different levels on the trivial jobs and the hard ones. You need version 2.1.292 or later, which `claude --version` will confirm.